**Q: We run self-hosted runners with `--git-ssh-rewrite ssh.bitbucket.org`. Anything to do before our developers update Claude Code to 2.1.335?**

Yes: update the runners first. Claude Code 2.1.335 (December 3, 2026) began treating ssh.bitbucket.org as Bitbucket Cloud. Sessions name bitbucket.org as their source, `--teleport` matches them, and OpenTelemetry repository attributes report bitbucket.org.

It also changed how `ssh.bitbucket.org` and `altssh.bitbucket.org` sources are sent. A self-hosted runner whose `--git-ssh-rewrite` lists only those hosts must be updated before users' CLIs are, or it clones over https.

Check the SSH key as well. On the updated runner, `--git-ssh-rewrite ssh.bitbucket.org` also covers bitbucket.org sources, so its key needs access to those repositories.